**Unanticipated problem, as the clinical-trial-protocol skill defines it**

An unanticipated problem involving risks to participants or others is defined in Anthropic's clinical-trial-protocol skill (protocol Section 8.4, per OHRP/FDA) as any incident, experience or outcome meeting all three of these criteria. First, it is unexpected, meaning the protocol, consent form, investigator brochure or device labeling does not describe it in nature, severity or frequency. Second, it is related or possibly related to participation in the research. Third, it suggests the research places participants or others at greater risk of harm than previously known or recognized.